**Module paths for Message Batches types in the Anthropic Rust SDK**

Four types used with Claude's Message Batches API come from `anthropic::types::messages::batches`: `BatchCreateRequest` (one batch entry), `BatchCreateRequestParams` (an entry's parameters), `MessageBatchProcessingStatus` (a batch's status) and `MessageBatchResult` (a request's outcome). `StopReason`, which tells why a message stopped, is imported from the parent path `anthropic::types::messages`.

```rust
use anthropic::types::messages::StopReason;
use anthropic::types::messages::batches::{
    BatchCreateRequest, BatchCreateRequestParams, MessageBatchProcessingStatus, MessageBatchResult,
};
```